**Fixing a failed Zoom recording download**

Two things matter when a Zoom recording download fails: the request should use Bearer authentication, and the client making it should follow redirects. This advice appears in the Quick Reference of a skill in the partner-built Zoom plugin for Claude, `build-zoom-rest-api-app`, published in the repository anthropics/knowledge-work-plugins. The same entry points to the skill's Recording Pipeline example, found at `examples/recording-pipeline.md`.